`ApiKey`, `AuthToken` and `BaseUrl` are the `AnthropicClient` properties in the Anthropic C# SDK that set the credential and the base URL for Claude API calls. Each one has a matching environment variable. Only `BaseUrl` comes with a default value.

| Property | Environment variable | Default value |
| --- | --- | --- |
| `ApiKey` | `ANTHROPIC_API_KEY` | None |
| `AuthToken` | `ANTHROPIC_AUTH_TOKEN` | None |
| `BaseUrl` | `ANTHROPIC_BASE_URL` | `"https://api.anthropic.com"` |